# Troubleshooting: Claude API spans are missing from a Go service's trace

**Symptom.** A Go service uses OpenTelemetry, but the API spans for its Claude API requests are not part of the service's trace. A span is one timed operation in a trace. In a connected trace, your application span contains the span from the Anthropic Go SDK, and that SDK span contains the API span.

**Check 1: is a propagator registered?** The propagator places trace context in request headers. Go's OpenTelemetry library does not install one by default, so the Anthropic SDK has nothing to send as `traceparent` and API spans cannot join. Add this at startup:

```go
otel.SetTextMapPropagator(propagation.TraceContext{})
```

**Check 2: is the call made inside your span?** Start a span and hand the context it returns to the SDK method:

```go
ctx, span := otel.Tracer("my-service").Start(ctx, "summarize_issues")
defer span.End()

message, err := client.Messages.New(ctx, params)
```

Look for code that starts a span and then passes a different context to `client.Messages.New`. The argument should be the `ctx` that `Start` returned.

**Check 3: does the request bypass the SDK?** Code that reaches the Claude API through raw HTTP or another client must add the trace context to the headers itself. Inject the active span's context into the request before sending it:

```go
propagation.TraceContext{}.Inject(ctx, propagation.HeaderCarrier(req.Header))
```

Here `ctx` carries the active span and `req` is the outgoing request.